Anneke manages identity for a university department that is moving staff to one company-style login for Claude Code. Behind the campus proxy, test sign-ins fail partway through the browser flow, and she needs to know what to unblock.

Organizations that use single sign-on (SSO) need extra hosts in the allowlist:

- `sso.claude.com` is part of the browser sign-in flow. If a proxy blocks it, SSO sign-ins can fail.
- `api.workos.com` is needed for SSO sign-in, in the browser the person signs in with.
- `auth.workos.com` is needed when the redirect URI or Assertion Consumer Service (ACS) URL in the identity provider's SSO settings for Claude is on that host. Anneke checks those settings to decide.
- `setup.workos.com` serves the pages that open when someone sets up or manages SSO or SCIM provisioning from claude.ai's organization settings, so her own browser needs it.